**Q: We revoked all of one person's Claude Code credentials. I searched the Compliance API output for their email address and the revocation event didn't match. What should I search on?**

Use their tagged account ID. In the `claude_code_credential_revoked` activity from `GET /v1/compliance/activities`, the `user_id` field is set when the revocation targeted every Claude Code credential minted for a user, and it holds a value like "user_01HX...". It never carries an email.

The tagged ID is the only form the revocation API accepts, so that is what gets recorded. It also means `user_id` joins against the account identifiers in other activities, which lets you line the revocation up with other events for the same account.